**How to get Claude Code to suggest your Terraform plugin**

Suppose your organization's marketplace has a `terraform-helpers` plugin, and you want Claude Code to recommend it to people doing Terraform work. Claude Code can suggest a plugin when a session matches signals that you define, such as files Claude has read or commands it has run.

1. As the marketplace operator, add a `relevance` object to the plugin's entry in `marketplace.json`:

```json
{
  "name": "your-marketplace",
  "owner": { "name": "Your Org" },
  "plugins": [
    {
      "name": "terraform-helpers",
      "source": "./plugins/terraform-helpers",
      "description": "Your organization's Terraform conventions and helpers",
      "relevance": {
        "topic": "Terraform",
        "signals": {
          "cli": ["terraform"],
          "filesRead": ["**/*.tf"]
        }
      }
    }
  ]
}
```

This entry makes the plugin relevant when Claude reads a `.tf` file or runs `terraform`.

2. Check the wording of `topic`. It fills the phrase "Working with *topic*?" in the spinner tip, the message shown below the spinner while Claude responds, so users here read "Working with Terraform?". The field is optional and may hold up to 64 characters. Leave it out and Claude Code uses the plugin name with each hyphen segment capitalized. A product name is the common choice, but a domain such as `design` works when the plugin name sounds unnatural as a topic.

3. Ask an administrator to allowlist the marketplace in managed settings. Until that happens, terminal users see no suggestions from it.

Sessions that match neither signal are left alone. In them, `terraform-helpers` keeps its usual position in the `/plugin` Discover list and never shows up as a spinner tip.